**Migrating gateway sign-in to the newer identity provider keys in Claude Desktop on 3P**

The newer way to describe an identity provider for gateway sign-in in Claude Desktop on third-party (3P) is `inferenceIdpOidc` with `inferenceCredentialKind: "external-idp"`, and `inferenceIdpAuthFlow` sets the sign-in flow alongside it. Wait to adopt them until all desktops in the fleet are on a release that reads them. They supersede `inferenceGatewayOidc` and `inferenceGatewayOidcAuthFlow` respectively, which are deprecated but still function and have no end date.